**Installing the MCP Registry CLI on macOS or Linux without Homebrew**

On a Mac or Linux machine, one shell line can detect the platform, fetch the matching archive and place the executable in `/usr/local/bin/`. It reads the OS from `uname -s` and the architecture from `uname -m`, rewriting `x86_64` as `amd64` and `aarch64` as `arm64`. What it installs is `mcp-publisher`, which publishes Model Context Protocol (MCP) server metadata to the MCP Registry, currently a preview service.

```bash
curl -L "https://github.com/modelcontextprotocol/registry/releases/latest/download/mcp-publisher_$(uname -s | tr '[:upper:]' '[:lower:]')_$(uname -m | sed 's/x86_64/amd64/;s/aarch64/arm64/').tar.gz" | tar xz mcp-publisher && sudo mv mcp-publisher /usr/local/bin/
```